**So I'm looking at a stock and wondering whether it's expensive. What price multiples and per-share figures can the analyzing-financial-statements skill give me?**

For valuation, the analyzing-financial-statements skill in Anthropic's claude-cookbooks repository covers five ratios: P/E (price to earnings), P/B (price to book), P/S (price to sales), EV/EBITDA (enterprise value to earnings before interest, taxes, depreciation and amortization) and PEG (price/earnings to growth). A separate category, per-share metrics, has three entries: EPS (earnings per share), book value per share and dividend per share. The skill calculates these figures and interprets them. Its own limitations note that it requires accurate financial data and that historical data doesn't guarantee future performance.